**Why a late joiner misses earlier commands**

A participant who enters a Zoom Video SDK session after a custom command was sent will not get that command. For instance, a game state message broadcast before the person joined does not reach them. The cause is that commands on the command channel are not persisted. This warning appears on the "Command Channel" Windows example page in the Zoom plugin of Anthropic's knowledge-work-plugins repository.